Not every Claude Console organization can be assumed to support inviting, promoting, changing or removing admins through the Admin API. Picture an admin who signed in with the `ant` CLI, sends the token from an address on the IP allowlist, and still sees the request rejected. Credential and address both qualify, so the organization might not support managing admins through the API, and the admin should try the Claude Console instead. The symptom of this case is a 400 with no code in `error.details.error_code`.